**Computer use in Claude Code**

Computer use, the beta feature that lets Claude take screenshots and work in approved apps, was extended to Claude Code according to a December 10 update. Anthropic added that update to its November 20, 2026 Claude changelog entry on computer use for Team and Enterprise. It lists the Code tab of Claude Desktop on Mac and Windows, and the terminal on Mac.